Anthropic's December 9, 2025 article "How enterprises are building AI agents in 2026" stated that coding had been the proving ground for AI agents but was just the beginning. It ended with a forecast: as agents expand into research, customer service, financial planning and supply chain operations, organizations that build expertise now will capture disproportionate value as the technology matures.